A developer is building an agent that maintains a legacy accounting codebase. Some files run to tens of thousands of lines, and she wants a say in how much text comes back when Claude opens one. Her current plan is to pre-cut large files into fragments before the agent starts.

The text editor tool on Claude Platform has a version with a setting for this. `text_editor_20250728`, released on July 28, 2025, adds an optional `max_characters` parameter that controls the truncation length when viewing large files. The same version also fixes some issues from previous versions. She switches her agent to `text_editor_20250728` and sets `max_characters` to the length at which file views should be cut off. Since the parameter is optional, agents with no such need can omit it.